The archive download in the Plugins API for Claude Enterprise organizations, `GET /v1/organizations/plugins/{plugin_id}/versions/{version}/content`, is not blocked by content scanning. Whatever result the scan gave a version, its `.zip` is returned, which lets an admin inspect versions that are withheld from members. The bytes are exactly those that were stored. When the plugin is organization-owned and sits in a `manual` marketplace, that same archive can be uploaded without changes as a new version, on the condition that it satisfies the upload requirements currently in force.